**Q: So if Claude Code's auto mode screens every action for me, I can stop checking what Claude does, even on our production systems, right?**

No, Anthropic advises against that for high-stakes work. In its August 7, 2026 article, Anthropic says it believes auto mode reduces risk for most users. It also states that auto mode relies on classification systems and therefore does not eliminate risk. Auto mode works by having a classifier check each tool call in place of a permission prompt, so its protection depends on that classifier. For high-stakes changes to production infrastructure, Anthropic still recommends reviewing Claude's actions yourself.